Staff at a public aquarium ask an assistant to log feedings. The developer reasons that any tool input which parsed without an error must be well formed, so the logging function uses the tank name and the amount directly.

Parsing and correctness are separate things in the Claude TypeScript SDK. With eager input streaming, where tool input is sent as it is generated, the SDK parses each input when its block closes. That parser is tolerant and can let through malformed input with missing or mistyped fields. Defining the tool with `betaZodTool` adds the check: the beta tool runner validates against the Zod schema before calling `run`.

```typescript
const logFeeding = betaZodTool({
  name: "log_feeding",
  description: "Record a feeding for a tank",
  inputSchema: z.object({ tank: z.string(), food: z.string() }),
  run: async ({ tank, food }) => `Logged ${food} for ${tank}`,
  eager_input_streaming: true,
});
```

That option works on `@anthropic-ai/sdk` 0.136.0 and later; earlier releases use `{ ...betaZodTool({...}), eager_input_streaming: true }`. A `betaTool()` JSON-Schema tool gets no such validation and must check inside `run`.